Input tokens can swell when an onboarding assistant on the Claude API copies an employee handbook into each call, or when users' photos and PDF attachments go into the context at their original size. Someone estimating cost from the application's code checks for both habits: the same manual repeated in every request, and images, PDFs or big files passed in whole. In a cost profile these are the reference-material check and the media check.